**I'm writing a parser for Claude Code's `hook_plugin_metrics` OTel event. What fields should it expect, and can the plugin's metrics be free-form strings?**

They can't be strings. Each `claude_code.hook_plugin_metrics` event, logged when an official-marketplace plugin hook emits per-invocation metrics, holds up to 20 keys supplied by the plugin. Every value is either a Boolean or a number. The key names match `^[a-z][a-z0-9_]{0,39}$`, which means a lowercase letter followed by lowercase letters, digits, or underscores, 40 characters at most.

Two further attributes tell you where the metrics came from. `plugin_id` identifies the plugin in `<name>@<marketplace>` form, and `hook_event` is the type of hook event that emitted them. The standard attributes, `event.name`, `event.timestamp`, and `event.sequence` are there as well.